Rotating the key material behind an Anthropic Workspace's customer-managed encryption key (CMEK) happens on the cloud KMS, where the underlying key is rotated. Swapping in a different key on the Workspace is not an option, since an attached key can be neither removed nor exchanged for another. The write-once field that records the attachment is `external_key_id`, which keeps its value through a rotation. The Anthropic Terraform provider exposes it in the `anthropic_beta_workspaces` data source.